**Incident write-up: a Python job whose Claude API logs told us nothing**

*Summary.* A nightly job built on the Anthropic Python SDK failed for several runs, and each log line said only "call failed".

*Cause of the thin logs.* The job caught `anthropic.APIError` and discarded the exception. That class is the base for what the SDK raises when it cannot connect and when the API answers with a 4xx or 5xx response, so the handler caught both kinds of failure without telling them apart.

*First fix.* Two subclasses carry more detail, each in its own place. `APIConnectionError` means that the API was unreachable or that the request timed out (timeouts use its subclass `APITimeoutError`), and the underlying exception is in `__cause__`. `APIStatusError` means that an error response arrived. Its `status_code` holds the status, and its `response` holds the raw `httpx2.Response` with headers.

```python
import anthropic

client = anthropic.Anthropic()

try:
    message = client.messages.create(
        max_tokens=1024,
        messages=[{"role": "user", "content": "Hello, Claude"}],
        model="claude-opus-5-6",
    )
    print(message._request_id)
except anthropic.APIConnectionError as err:
    print(err.__cause__)
except anthropic.APIStatusError as err:
    print(err.status_code, err.response)
```

*Second fix.* The job had never recorded request IDs, because an engineer took `_request_id` for a private attribute. It is public, and it is an exception to the rule: other names with a `_` prefix are private unless documented otherwise. The SDK fills it from the `request-id` response header on the object that most methods return, and Anthropic asks for it when a request is reported.

*Follow-up.* One step of the job uses `with client.messages.stream(...) as stream`, and it now logs `stream.request_id`. Reading `_request_id` from the stream-built message, or from any nested object, would raise `AttributeError`.